The 30-minute limit in connector sign-up with Claude (a Beta Service) applies to Claude's request, the authorization request that Claude sends to your connector's authorization server. Your server notes the current time at the moment it saves that request. At the end of the flow, it compares that time with the clock and redirects to the request's `redirect_uri` only when fewer than 30 minutes have passed. Any sign-up steps for a new account run in the same browser session, and they should be brief.